**I'm about to turn on single sign-on for Claude Enterprise and I'm nervous about locking us out if the group sync goes wrong. How do people guard against that?**

Give at least two members the Owner role, and do it before you configure single sign-on. This is your lockout insurance: it keeps a misconfigured group sync from shutting your own admin team out of the very settings that would repair it.

If you aren't using identity provider (IdP) role mappings, assign those Owners directly by name and not through a group, so a sync error can't remove their admin access. If you do use IdP role mappings, put the same people in the group mapped to Owner before you save the mapping.